# /deploy-checklist With and Without Connectors

Commands in the Engineering plugin from Anthropic's knowledge-work-plugins repository work standalone on what the user supplies, and do more when MCP connectors link them to other tools. The `/deploy-checklist` skill, which generates a pre-deployment checklist, gives Claude extra instructions for three kinds of connector.

| Connector | What the skill tells Claude to do when it is connected |
|---|---|
| Source control | Pull the release diff and the list of changes, and verify that all pull requests (PRs) are approved and merged |
| CI/CD | Check build and test status automatically, and verify that the pipeline is green before deploy |
| Monitoring | Pre-fill rollback trigger thresholds from current baselines, and set up a post-deploy metric watch |

Each row is conditional on its own connector. With only source control connected, for instance, the diff and PR instructions apply and the pipeline and monitoring instructions do not.

The Rollback Triggers section of the checklist shows the difference clearly. The template provides three conditions, each with a placeholder:

```markdown
### Rollback Triggers
- Error rate exceeds [X]%
- P50 latency exceeds [X]ms
- [Critical user flow] fails
```

The first condition is an error-rate percentage, the second is P50 (median) latency in milliseconds, and the third is the failure of a named critical user flow. Without a monitoring tool, the placeholders remain to be filled in from the user's input. With monitoring connected, the skill directs Claude to supply thresholds up front from current baselines.